**A thread agent with only a model**

Diego's log importer at an accounting software company crashed on one record. It expected each thread's agent to have a name, tools and a system prompt, and this one had only a type and a model.

The record describes an advisor. In the Claude API's beta Managed Agents sessions endpoints, the `agent` field of a session thread can have `type: "advisor"`. That shape, `BetaManagedAgentsAdvisor`, is a platform advisor roster entry: a model that the session's primary thread may consult mid-turn. The primary thread is the one thread in each session whose `parent_thread_id` is null.

An advisor entry has two fields, `type` and `model`, and `model` is a string holding the advisor model id. Diego's importer should branch on `agent.type`, and for `"advisor"` it should record `agent.model` as a plain string without looking for `name`, `tools` or `system`.